# Decision guide: which endpoint action fits each platform for the Claude Science desktop app

Use this guide when reading or revisiting endpoint policy for the standalone Claude Science desktop app. Access to that app ended on December 16, 2026 (January 8, 2027 for Enterprise), and Claude Science is now in Claude. The app executes analysis code in a local sandbox on each member's computer, and what endpoint detection and response (EDR) software sees of it depends on the operating system.

**You want to watch analysis processes on Macs.** Host-level EDR can do this, because on macOS the sandboxed processes are ordinary child processes.

**You expect the same view on Linux.** Adjust the expectation. Linux runs the sandboxed processes in their own PID (process ID) namespace with an isolated process view, so host-level EDR doesn't show them as ordinary children of the app.

**You are deciding whether to grant administrator approval on Windows.** Windows asks once, and approval is optional. The choice follows from what members run:

| Members need | Approval required? |
| - | - |
| Python cells | No |
| R cells | No |
| Command Prompt scripts inside cells | Yes |
| git inside cells | Yes |
| PowerShell cells that change folders | Yes |

**You need to know which folder to exclude from scanning on Windows.** Read the app's error message. When security software holds the sandbox launcher (the component inside the app that starts sandboxed processes) or quarantines files in an analysis environment, Claude Science names the affected folder so that an admin can add an exclusion.